The error `This organization doesn't allow signing in without an API key` can stop an `ant` CLI admin sign-in to a Claude Console organization. The fix is to rerun the sign-in commands, passing `--scope "org:admin"` where `--admin` was:

```bash
ant auth login --profile admin --scope "org:admin"
export ANTHROPIC_AUTH_TOKEN=$(ant auth print-credentials \
  --profile admin --access-token)
```

Expect a limit on the token this produces. It can manage the organization, but it can't call Claude.